**Handling `ZOOM_SDK_SECRET`**

`ZOOM_SDK_SECRET` is the required `.env` key used for SDK auth signing with the Zoom Cobrowse SDK, and it should be kept server-side. The Cobrowse SDK reference in the Zoom plugin for Claude, published in `anthropics/knowledge-work-plugins`, states this in its notes: "Keep `ZOOM_SDK_SECRET` server-side." The value itself is found in the Zoom Marketplace, under App Credentials for the Cobrowse/Contact Center SDK app. Its companion required key is `ZOOM_SDK_KEY`, which is used for SDK identity.